**Am I right that MSApps Mac Agent Hygiene gives me a plan before it cleans anything up?**

That's right. The Claude marketplace listing for MSApps Mac Agent Hygiene describes its approach as "Plan first, apply on confirm." The plugin produces a plan, and the plan is applied once it has been confirmed. The cleanup work the plugin does on a Mac running Claude Code agents consists of clearing regenerable caches (Xcode DerivedData, leftover plugin clones and browser-profile caches) and reaping stale git worktrees that are clean and already pushed.